# Thinking budgets and effort on Claude Sonnet 5.6

Code written for Claude Sonnet 4.6, Sonnet 4.5, Sonnet 4 or Haiku 4.5 may set a thinking budget: a `budget_tokens` number inside a `thinking` object of type `"enabled"`. Claude Sonnet 5.6 refuses that shape. A Messages API request carrying `thinking: {"type": "enabled", "budget_tokens": N}` fails with a 400 error:

```text
"thinking.type.enabled" is not supported for this model. Use "thinking.type.adaptive" and "output_config.effort" to control thinking behavior.
```

Two settings take over. Adaptive thinking lets the model determine when and how much to think, and an effort level steers the amount. No fixed conversion turns a token budget into a level. The recommended method is to test two or three levels, beginning with `medium`.

In the Python SDK, a budgeted call looks like this:

```python
client.messages.create(
    model="claude-sonnet-4-6",
    max_tokens=16000,
    thinking={"type": "enabled", "budget_tokens": 10000},
    messages=[{"role": "user", "content": "..."}],
)
```

The migrated call is:

```python
client.messages.create(
    model="claude-sonnet-5-6",
    max_tokens=16000,
    thinking={"type": "adaptive"},
    output_config={"effort": "medium"},  # or "max", "xhigh", "high", "low"
    messages=[{"role": "user", "content": "..."}],
)
```

One difference raises no error. Sonnet 4.6, Sonnet 4.5, Sonnet 4 and Haiku 4.5 default to the `"summarized"` display mode, which returns summaries of the reasoning. On Sonnet 5.6, a `thinking` block by default holds a signature and no text. An application that showed thinking text must therefore set `display` to `"summarized"` in its thinking configuration. On Sonnet 5.6, that value returns reasoning summaries together with the progress updates the model writes between tool calls.